A workplace technology coordinator runs the channel where colleagues ask how to use the company's AI tool. Answering it eats most of his day, and many questions repeat, but he doesn't want unreviewed replies going out.

Cyera handled its internal Ask Claude channel with a scheduled task, according to Anthropic's Claude Enterprise case study. About every 30 minutes the task checks the channel, reads new messages against Cyera's knowledge bases and past answers, and drafts replies for the channel owner to review. Daily triage fell from five or six hours to roughly 30 minutes. The setup follows a pattern that the case study says Cyera's Claude workflows share: an agent takes the repetitive first pass, and a person reviews before anything ships.